**What does a Python loop for Managed Agents custom tools look like?**

*Need allow, ask and deny handled. Example?*

Branch on `evaluated_permission` in Claude Managed Agents (beta). `call_tool` and `approved_by_user` are your functions:

```python
def send_result(event):
    client.beta.sessions.events.send(session.id, events=[{
        "type": "user.custom_tool_result",
        "custom_tool_use_id": event.id,
        "content": [{"type": "text", "text": call_tool(event.name, event.input)}],
    }])

with client.beta.sessions.events.stream(session.id) as stream:
    for event in stream:
        match event.type:
            case "agent.custom_tool_use":
                match event.evaluated_permission:
                    case "allow":
                        send_result(event)
                    case "ask":
                        approved = approved_by_user(event.name, event.input)
                        client.beta.sessions.events.send(session.id, events=[{
                            "type": "user.tool_confirmation",
                            "tool_use_id": event.id,
                            "result": "allow" if approved else "deny",
                        }])
                        if approved:
                            send_result(event)
            case "session.status_idle" if event.stop_reason.type != "requires_action":
                break
```

A denied call gets no result from you, because the server answers it. The loop exits on any idle reason other than `requires_action`. It doesn't handle dropped streams, restarts, or confirmations for built-in or MCP tools.